The Zoom plugin's "Send Raw Data (Virtual Camera & Microphone)" guide covers the case where a virtual microphone, meaning custom audio sent into a meeting through the Zoom Meeting SDK for Windows, produces only silence. Its table labels the problem "Audio silent", gives a wrong chunk size as the cause, and says to send the audio in chunks of 640 bytes.